Dmitri has been launching his team's Claude Code session worker by hand in a terminal, sometimes before the firewall rules have loaded. He wants systemd to start it under the right account and in the right order.

The example unit for a Claude Code self-hosted runner behind the self-hosted Agent Proxy (public beta) does this on Debian or Ubuntu on x86-64. As root, he saves it as `/etc/systemd/system/claude-runner.service`. These lines from it set the order, account, and command:

```ini
[Unit]
Requires=claude-runner-egress.service
Wants=network-online.target
After=claude-runner-egress.service network-online.target

[Service]
User=claude
Group=claude
ExecStart=/usr/local/bin/claude self-hosted-runner --environment-secret-file /etc/claude/environment-secret --base-dir /workspace --capacity 1
```

The runner runs as the `claude` user and group. It requires `claude-runner-egress.service`, the unit for the egress rule that limits what runners can reach, and starts after that unit and `network-online.target`. The full unit also has pre-start checks, proxy settings, and hardening lines, and Dmitri starts it only once per VM.